# Reference card: Claude Code hook matchers that filter on names and types

In Claude Code hooks, the `matcher` field isn't always compared with a tool name. The events below filter on a name or a type of another kind.

| Event | Compared with | Example values |
| :- | :- | :- |
| `SubagentStart`, `SubagentStop` | Agent type | `general-purpose`, `Explore`, `Plan`, a custom agent name, `^my-plugin:reviewer$` |
| `PreModelSwitch`, `PostModelSwitch` | Canonical name of the model switched to | `claude-opus-5`, `claude-opus-4-6\|claude-opus-5`, `.*opus.*` |
| `UserPromptExpansion` | Command name | Your skill or command names |
| `PreSkillShellCommand` | Tool that runs the command | `Bash`, `PowerShell` |
| `Elicitation`, `ElicitationResult` | MCP server name | Your configured server names |
| `Notification` | Notification type | Listed below |

The two subagent events share one set of values, and `^my-plugin:reviewer$` shows the form for a plugin-scoped agent. For the model-switch events, Claude Code first derives a canonical name from the `to_model` input field and evaluates the matcher against that name.

Notification types can be grouped by subject:

* **Prompts:** `permission_prompt`, `idle_prompt`
* **Authentication:** `auth_success`, `auth_storage_failure`
* **Elicitation:** `elicitation_dialog`, `elicitation_url_dialog`, `elicitation_complete`, `elicitation_response`
* **Agents:** `agent_needs_input`, `agent_completed`
* **Quota auto-resume:** `quota_auto_resume_fired`, `quota_auto_resume_stale`, `quota_auto_resume_disabled`
* **Plugins:** `plugin_notification`

Elicitation appears in two places. A value like `elicitation_dialog` belongs in a `Notification` matcher, whereas the `Elicitation` and `ElicitationResult` events expect the name of an MCP server you have configured.